`anthropic-java` is the artifactId of the Anthropic Java SDK, published under the groupId `com.anthropic`. Maven Central lists its current version, and the Claude API quickstart uses 3.27.0. In the quickstart's `pom.xml`, the SDK is declared as a dependency and the `maven.compiler.release` property is set to 25.

```xml
<properties>
  <maven.compiler.release>25</maven.compiler.release>
</properties>
<dependencies>
  <dependency>
    <groupId>com.anthropic</groupId>
    <artifactId>anthropic-java</artifactId>
    <version>3.27.0</version>
  </dependency>
</dependencies>
```